# FAQ: what goes into a continue request, and when to send it

These answers apply to message threads on the Claude Messages API, a beta feature that needs the `message-threads-2026-08-12` header on every request. A *continue request* sends only new messages and points at the previous response through `previous_message_id`.

**I stream responses and already have the `id`. May I continue right away?**
No. The `id` is delivered in `message_start`, but it should be used only after `message_stop`. A continue request that goes out earlier can return a 404.

**The response stopped with `pause_turn`. What do I send?**
Send a continue request from the paused response's `id` with an empty message list. The thread-related part of the body is:

```json
{
  "thread": {"type": "continue", "previous_message_id": "<paused response id>"},
  "messages": []
}
```

Hold back any new `user` message while the turn is paused. If this request returns a 404, send the full conversation in a new create request, and include the paused response in it.

**Can I switch on server-side `fallbacks` halfway through?**
Not on the same thread. On the Claude API, `fallbacks` is present on every request of a thread or on none of them. Changing its value is allowed. Adding the field or dropping it returns a 400 with the code `thread_fingerprint_mismatch`.

**Is a top-level `cache_control` on the create request enough to cache every turn?**
It has to be repeated on every request, because it is a fixed field of the thread. The API places it on the last cacheable block of each request's `messages`.

**Why do my first turns show no caching?**
Nothing is cached until the full conversation, counted together with `system` and `tools`, reaches the minimum cacheable length.